The `xlsx` skill in the Excel demo of Anthropic's claude-agent-sdk-demos repository has a formula construction rule on where assumptions belong in a financial model. All assumptions, such as growth rates, margins and multiples, go in separate assumption cells, and formulas use cell references instead of hardcoded values. Its example prefers the first formula below to the second:

```
=B5*(1+$B$6)
=B5*1.05
```